wander-onboarding is the part of the Wander.md plugin for Claude that starts a person on Wander. The plugin's Claude marketplace listing gives it three tasks: it lists the vaults that the connection can see, it offers a new vault when there is none, and it says how writes and undo work. The listing directs its use to the moment when the person first asks about Wander.